`zoomSdk.postMessage()` sends a message from one instance of a Zoom App to the other, and its `payload` is a JSON string. The Zoom plugin's zoom-apps-sdk skill notes that these messages must be stringified and parsed: the sender wraps its object in `JSON.stringify`, and the receiver's `onMessage` listener applies `JSON.parse` to `event.payload`.

```javascript
await zoomSdk.postMessage({
  payload: JSON.stringify({ type: 'greeting', data: 'Hello from this instance!' })
});

zoomSdk.addEventListener('onMessage', (event) => {
  const message = JSON.parse(event.payload);
  console.log('Received:', message.type, message.data);
});
```